**"Before you start optimizing" in the Claude API cost guide**

"Before you start optimizing" is the first step in the Claude Cookbook guide "Cost Optimization on the Claude API", published August 9, 2026. It tells builders to confirm that their agent actually works before touching its cost, regardless of whether the unit economics scale yet. The reasoning is that a team unable to build an agent that solves the problem will not be able to build a cost-optimal one either. Levers such as prompt caching, batching and model selection come after this step.